**Eleven intent tools in one Claude marketplace plugin**

Half of the 22 tools in one Claude marketplace listing carry the word intent in their names. Three start with get: `get_current_intent`, `get_intent` and `get_intent_relations`. Two start with update: `update_intent` and `update_intent_status`. The remaining six are `list_intents`, `search_intents`, `analyze_intent_graph`, `create_intent`, `intent_save` and `intent_export`. All eleven belong to Pathmode, the plugin whose MCP server links Claude Code, Cursor and other AI agents to a product team's Intent Layer.